The error `cannot be used as an advisor in a request that uses async tools` refers to the advisor tool's `model` in the Claude Messages API. It is a 400 returned when the request uses async tools and that advisor model doesn't support them. Either point `model` at an advisor model that supports async tools, or remove the advisor tool from `tools`. Both edits can fail the prefix check if `messages` have thinking blocks, and removal comes with further conditions of its own in multi-turn conversations.